**Suppose a user toggles from Claude Sonnet 5.6 to Claude Sonnet 5.5 and then back again. Is the original reasoning gone for good?**

Not if you keep it in the history you send. Thinking blocks, which hold the model's reasoning, carry over from Claude Sonnet 5.6 only to Claude Opus 5.6. For a request to any other model, Claude Sonnet 5.5 included, the API drops the Claude Sonnet 5.6 blocks from that request.

Keep sending the full conversation history, with those blocks in it, on every turn. When the user toggles back, Claude Sonnet 5.6 can read its own blocks again. This is narrower than the behavior of Claude Sonnet 5.5, whose thinking blocks carry over to several other models.